# Questions and answers: the boundaries of a Claude limit reset

A limit reset is an occasional offer for eligible Claude plans that restores usage. The answers below cover what it leaves untouched and where it applies.

**Will a reset refund extra usage that I've already been billed for?**
No. Extra usage that has already been billed isn't refunded when you use a limit reset.

**Does it add to or subtract from my usage credits?**
It does neither. Your usage credit balance is the same after the reset as it was before.

**Does my week start over from the day I use it?**
The weekly schedule doesn't shift. Your weekly limits continue to reset on their usual day and time.

**Can I keep an unused reset if I change plans?**
Not if you downgrade or cancel. Either change, made before you use the reset, means that the reset is no longer available, so use it first if you want it.

**Can I trigger it from Claude Code?**
Not currently. Claude Code in the terminal or IDE doesn't have the "Reset for free" button. Use Claude in a browser, on Claude Desktop or on the mobile apps instead.

**Does Claude Code benefit from a reset used elsewhere?**
Yes. Usage limits are shared across your Claude account, so whatever usage the reset restores is also available when you work in Claude Code.